Down at the harbor, a sailing club's notice screen runs on Rust and should show a knot-tying tip each morning. Its maintainer, who has used Claude from Python, starts writing a loop over content blocks and guessing at import paths. The Anthropic Rust SDK quickstart needs no such loop: `message.text()` goes straight into `println!`. As for imports, `Client` lives at the crate root, while `MessageCreateParams`, `MessageParam` and `Model` are in `anthropic::types::messages`.

```rust
use anthropic::{
    Client,
    types::messages::{MessageCreateParams, MessageParam, Model},
};

#[tokio::main]
async fn main() -> anthropic::Result<()> {
    let client = Client::from_env()?;

    let question = MessageParam::user("Give one short tip for tying a bowline.");
    let params = MessageCreateParams::builder()
        .model(Model::ClaudeOpus5_6)
        .max_tokens(1000)
        .messages([question])
        .build();
    let message = client.messages().create(params).await?;

    println!("{}", message.text());
    Ok(())
}
```

On the builder, the model is `Model::ClaudeOpus5_6` and the limit is set with the snake-case method `.max_tokens(1000)`.